**Usage we meant for a linked customer showed up on our own Claude bill. How could that happen?**

Check two known traps with customer access tokens in Linked billing (Claude Platform OAuth, beta).

First, `ANTHROPIC_API_KEY` may still be set in that environment. The `ant` CLI, and any Anthropic SDK client that reads the token from `ANTHROPIC_AUTH_TOKEN`, send the API key instead of the customer's token, so Anthropic can bill you. Unset the key wherever a customer token is used.

Second, your token lookup may have come back empty. An SDK client built with a null token might fall back to your own credential. When no token is found for the customer, stop before constructing the client.